Just before a newsroom's copy-desk agent hands back an edited article, its developer wants Claude to hear one instruction about the style guide, and then stop reading it so that later turns aren't cluttered.

The Claude API handles this with a turn-scoped system message, on models and platforms that accept mid-conversation system messages. Set `clear_at` to `"next_user_message"` and send the beta header `mid-conversation-system-clear-at-2026-08-21`:

```json
{
  "role": "system",
  "clear_at": "next_user_message",
  "content": "Check the headline against the style guide before you report that the edit is done."
}
```

The API clears it when the next user message arrives. The message still stays in your `messages` array, because removing it makes the preserved thinking after it invalid.

If the header isn't sent, the fallback is a plain system message that you leave in place. That one never clears, so repeated reminders pile up. On Claude Sonnet 5.5, don't send a reminder after every tool result.